**Can Claude Desktop on 3P get its bootstrap request headers from a script? I'd rather not hardcode the token.**

Yes. On third-party (3P) deployments, point `bootstrapHeadersHelper` ("Bootstrap headers helper script", a string, since version 1.32885.1) at the absolute path of an executable. That program must print a JSON object of headers for the request that fetches configuration from your bootstrap server, for example:

```json
{"Authorization": "Bearer …"}
```

Claude Desktop runs the script with no arguments and reuses its output for a few minutes. The output is merged over the static headers in `bootstrapHeaders`, and where both define the same header, the helper's value wins. The key belongs in an MDM profile or the local configuration file.